**`matches[].entityId` in the TRES `matchApAr` mutation**

`matches[].entityId` tells the TRES `matchApAr` mutation which ERP invoice or bill a sub-transaction is matched to. As the `tres-invoice-bill-matching` skill in the TRES Finance plugin for Claude Code documents it, the value must be an integer, the database `id` taken from one of these fields:

```
erpInvoices.results[].id
erpBills.results[].id
```

The human-facing `invoiceNumber` or `billNumber` is not a valid substitute. A string fails with "Int cannot represent non-integer value", and a bill number looks up nothing and fails with "One or more Bill IDs not found".